**`API_TOKEN` in Docker Compose setup**

`API_TOKEN` carries the setup token into setup on the first Docker Compose host of a Claude Enterprise MCP tunnel. Use it when setup needs a token or you got a new one, from the deployment directory:

```bash
(
  printf 'Setup token: '; read -rs API_TOKEN; echo
  export API_TOKEN
  docker compose run --rm -T -e API_TOKEN setup </dev/null
)
```

When no token is needed, as with your own certificate authority (CA), `docker compose run --rm -T setup` is enough. Setup stores its CA and the proxy's server certificate in `data/` and keeps any CA already there. The closing log line is `init completed successfully`. Research preview tunnels need release 3.0.0 or later.